**A capability to confirm when science plugins go unused**

If Claude keeps replying without the plugins from the Claude Science beta, a switched-off capability may be the reason. Who can fix it depends on the plan: Team and Enterprise members depend on an Owner, while Pro, Max, and Ultra subscribers can open **Settings > Capabilities** themselves. The setting to confirm is labeled **Code execution and file creation** in some accounts and **Create and edit files** in others.